**I pasted my token in again and Claude Code gave me the same invalid header value error. What am I supposed to do differently?**

Stop pasting from the same place. The error means the value has a character an HTTP header can't carry, usually an invisible character or stray line break picked up from a document or chat, and a second paste from there can bring it along again. Look at the message for two things: the variable or setting it names, and the character position it reports. Set that variable or setting again, typing the characters around the position by hand. Then check which credential source Claude Code has active:

```text
/status
```